**I passed `permissions.defaultMode` to `applyFlagSettings()` to change how my running session asks for approval. The session kept its old mode. What did I miss?**

That key doesn't move a running session. In the TypeScript Agent SDK, `applyFlagSettings()` is the general `Query` method for changing settings mid-session, but if you pass it `permissions.defaultMode`, the running session keeps its permission mode.

Call `setPermissionMode()` on the same `Query` object to change the permission mode mid-session. It is the dedicated setter for that job. Both methods are available only in streaming input mode.

Other parts of `permissions` do respond to `applyFlagSettings()`: the `permissions` rules and `permissions.additionalDirectories` apply on the next turn.